**Why waiting for a complete Claude policy stalls nonprofits**

Organizations that hold out for one all-encompassing document on AI tend to stall, and the next Claude product update would reopen that document anyway. A narrower start avoids the problem: pick the clearest need, whether that's a single program team, a single kind of data or a single connector to another system, and write for that. Additions follow when staff raise new use cases or the product shifts. Claude Academy recommends building a nonprofit's AI use policy this way on both Team and Enterprise plans.